Bringing a collaborator onto a Tella video from Claude corresponds to a tool named `add_collaborator_to_video`. Tagging has `add_video_tag`, `create_tag` and `delete_tag`, and playlists have `add_video_to_playlist`, `create_playlist`, `delete_playlist`, `create_playlist_group` and `delete_playlist_group`. New content and library items correspond to `create_video`, `create_source` and `add_library_item`. These library, creation and sharing tools belong to the Tella connector, listed in the Claude marketplace for the video recording tool Tella.